`NewToolRunnerStreaming()` and `AllStreaming()` work as a pair in Anthropic's Go SDK for the Claude API. The first builds the streaming variant of the tool runner, the beta helper that handles the tool use loop automatically. The second iterates over that streaming runner. The non-streaming equivalents are `NewToolRunner` for building and `All()` for iterating over each message, so the streaming names are the same ones with a `Streaming` suffix.